Back from a month of leave, the lead engineer of a circuit design assistant reads a handover note from late June 2026: "Can't reach Fable, evaluation on hold." He wants the hardest design reviews tested on that model and needs to know whether the note still applies.

It is out of date. On July 1, 2026, Anthropic restored access to Claude Fable 5 and Claude Mythos 5, and published a statement about it at anthropic.com/news/redeploying-fable-5.

The two models had launched on June 9, 2026 for different audiences. Claude Fable 5 (`claude-fable-5`) was introduced as Anthropic's most capable model open to all customers, while Claude Mythos 5 (`claude-mythos-5`) was for Project Glasswing participants. For a team outside Project Glasswing, Claude Fable 5 is the one to use, so the engineer resumes the evaluation by sending requests to `claude-fable-5`.